**Changing one request's time limit without building another client (Java)**

A shared `AnthropicClient` may serve many parts of a program, so altering its default timeout would affect all of them. When just one Claude API call should give up after 30 seconds, the limit can travel with that call. The Anthropic Java SDK accepts it as an extra argument of type `com.anthropic.core.RequestOptions`. In this example, `params` is a `MessageCreateParams` built earlier.

```java
import com.anthropic.core.RequestOptions;
import java.time.Duration;

RequestOptions options = RequestOptions.builder()
    .timeout(Duration.ofSeconds(30))
    .build();

Message message = client.messages().create(params, options);
```